With a funding deadline close and a technical project to explain, a nonprofit technology director wonders whether a strong application can be written quickly. David-Alexandre Jost, Chief Technology and Innovations Officer of the Epilepsy Foundation, wrote a submission for an AWS Imagine grant in a single day with Claude. The submission was about Sage, the Foundation's Claude-powered epilepsy assistant. Jost told Anthropic that he had been using Claude daily for about six months. By the time he sat down to write, he said, it already had the context of how he works around Sage, including how he talks about the technical pieces and how he thinks about strategy. He said he could not have done it in a day on his own, and added: "Without Claude, I would have likely had to spend 4x as much time on this grant."